The same setup request can return `200` or `400` for one Slack ID in the beta Claude Tag API (Claude Enterprise only), depending on whether it includes settings. With no settings object it succeeds like a read, and with settings it's refused. An update that sends settings also gets `400`, as do attaching a Claude Tag Bundle and removal, though a Bundle that a person attached can be detached. This combination of results belongs to a group direct message that is already set up.